# Forum thread: "Rejected screenshots, then drifting clicks on my MacBook"

**Question.** I run Claude Opus 5.5 on the Claude API with `computer_toolset_20260801`, from Python. My Retina screen is 1440x900 in logical coordinates. Raw captures were refused, so I shrank them to 1280x800, and now every click falls above and to the left of its target.

**Answer.** The refusal is expected. Retina captures use a device pixel ratio of 2, so yours were 2880x1800, beyond the 2,576-pixel long edge that toolset models accept. The toolset rejects an oversized screenshot or zoom image and never downscales it, so shrinking belongs in your code.

The drift is the other half of that job. Claude answers in the pixel space of the image you returned. Multiply each coordinate by screen size over screenshot size, here 1440 / 1280 = 1.125, so (640, 400) becomes (720, 450). Check bounds first, pause so the UI can update, and log the action:

```python
import logging
import time

display_width, display_height = 1280, 800  # size of the returned screenshot
ratio = 1440 / 1280


def run_left_click(params):
    x, y = params["coordinate"]
    if not (0 <= x < display_width and 0 <= y < display_height):
        return False, "Coordinates out of bounds"
    click_at(x * ratio, y * ratio)  # your own mouse function
    time.sleep(0.5)
    logging.info(f"Action: left_click, Params: {params}, Result: ok")
    return True, None
```

If misses remain after this fix, read the log for their pattern. A click on an unrelated control usually means the instruction was ambiguous or a lookalike sits nearby, so name a position ("the blue Submit button in the bottom-right") and split the task into smaller steps. Accuracy that is poor everywhere suggests too little resolution, and 1280x720 is the baseline to try.